**Runtime requirement of `network.tlsTerminate`**

`network.tlsTerminate`, the TLS termination option of Anthropic Sandbox Runtime (srt), needs Node, or Bun 1.4 or later. It depends on an `http.Server` that serves a connection passed to it with `emit('connection')`. On an older Bun, `SandboxManager.initialize` throws before starting anything and names the runtime it found:

```
tlsTerminate needs Node, or Bun 1.4 or later (this is Bun 1.3.13)
```

A program made with `bun build --compile` runs on the Bun that built it, so the build must use Bun 1.4 or later. Without `tlsTerminate`, nothing changes on any runtime.